The GitHub connector is one of two prerequisites for choosing github.com repositories when starting a session in a Claude Code self-hosted environment. An Owner turns the connector on at https://claude.ai/admin-settings/connectors. The second prerequisite is individual: every developer needs a GitHub connection of their own. Self-hosted environments run cloud sessions on infrastructure the organization operates and are in public beta on Team and Enterprise plans.